**Self-hosted environments in Claude Tag**

A self-hosted environment runs Claude Tag sessions, Claude's work on Slack requests, on runners inside your own network. In these sessions Claude can use the connectors that an admin adds to reach external systems, but only through a self-hosted Agent Proxy, the network layer between the sandbox and external hosts. Federated connections are not an option here, since they need an Anthropic-hosted environment.